Add Widget is the iPhone and iPad route for placing a custom Claude widget (beta on Pro, Max, and Ultra) on the Home Screen:

1. Open the Claude app once so the device gets the widget.
2. Touch and hold the Home Screen, then tap "Edit."
3. Tap "Add Widget."
4. Choose Claude and swipe to Widgets in the desired size.
5. Tap "Add Widget," which opens a sheet.
6. Tap "Choose," then tap the widget.
7. Tap outside the sheet to close it.